Parse errors fill the log of a moving company's Ruby quote calculator. Claude passes room counts and distances to a pricing tool over a streamed request, and the developer has been trying to parse each arriving piece as a complete set of arguments.

While a response streams, tool input arrives only as fragments. The Anthropic Ruby SDK supplies the parsed version in the accumulated message, which `stream.accumulated_message` returns after waiting for the stream to end. Among its content blocks, those with type `:tool_use` hold the arguments in `input`.

```ruby
stream = client.messages.stream(
  model: :"claude-opus-5-6",
  max_tokens: 64000,
  tools: tools,  # the app's tool definitions
  messages: [{ role: "user", content: "Quote a three-room move over 40 km" }]
)

stream.accumulated_message.content.each do |block|
  puts block.input if block.type == :tool_use
end
```

The calculator reads `block.input` and drops its own parsing. The type is compared with the symbol `:tool_use`.